**Q: I've made my S3 bucket and I've been clicking around Zoom's site for a while now. Where is the switch that lets Video SDK recordings go to my own storage?**

The switch is in Zoom's Developer account web portal. Open Account Settings, go to General, and find Communications Content Storage Location. Toggle Bring Your Own Storage on there; this is the Zoom Video SDK feature, known as BYOS, that saves cloud recordings directly to your Amazon S3 bucket.

After turning it on, click Manage Storage and then Add Storage. In the setup order given by the BYOS guide in the Zoom plugin for Claude, this step follows creating the bucket and comes before choosing an authentication method.